Writes to `.git/`, `.vscode/`, `.claude/`, shell config files and other paths that had been protected can go through without a permission prompt as of Claude Code 2.1.126. A narrower step came first, in 2.1.121, covering only three directories: `.claude/agents/`, `.claude/commands/` and `.claude/skills/`. Catastrophic removal commands are the exception, since a prompt for them was kept as a safety net. Both changes apply to sessions run with the `--dangerously-skip-permissions` flag.